What happens when Claude Fable 5.2 (`claude-fable-5-2`) declines a request on policy grounds? The outcome depends on whether the caller opted in beforehand. If not, the request stops at the refusal. If so, a fallback model re-serves it within that same API call. The second outcome comes from server-side refusal fallbacks, a beta set through `Fallbacks` in the Claude Go SDK, whose documented platforms are limited to the Claude API and Claude Models on Google Cloud (Anthropic managed).